A developer at a real estate portal is converting his listing-blurb generator from single Claude calls to one bulk submission. He knows the parameters of a normal call, and he is unsure how to package each one or where the Python types live.

The Message Batches API takes a list of requests for asynchronous processing. In the Anthropic Python SDK, each entry is a `Request` with two parts: `custom_id`, his own label for it, and `params`, the Messages API parameters wrapped in `MessageCreateParamsNonStreaming`.

```python
from anthropic.types.message_create_params import MessageCreateParamsNonStreaming
from anthropic.types.messages.batch_create_params import Request

request = Request(
    custom_id="listing-1",
    params=MessageCreateParamsNonStreaming(
        model="claude-opus-5-6",
        max_tokens=16000,
        messages=[{"role": "user", "content": "Write a blurb for a two-bedroom loft"}]
    )
)
```

The two imports come from different modules. `Request` is in `anthropic.types.messages.batch_create_params`, while `MessageCreateParamsNonStreaming` is in `anthropic.types.message_create_params`. A list of such objects goes to `client.messages.batches.create(requests=...)`.